`POST /v1/user_profiles` is the Claude API endpoint that creates a user profile, the record that lets Anthropic tell one end customer's traffic from the rest. Call it from the code that serves your end customers, creating a profile for each of them. The response contains an opaque ID that begins with `uprof_`. Keep that ID and send it on every request you make for the customer. As a final step, check that the customer's requests actually carry it.